**Plugin hooks and Claude Code commands**

Plugin hooks execute automatically on events, according to the command-development reference in Anthropic's plugin-dev plugin. Claude Code plugin commands can prepare state for hooks, and the hook interaction should be documented in the command. The reference's example is a commit command that stages changes with `git add $1`, commits with `git commit -m "$2"`, and notes that the commit will trigger the plugin's pre-commit hook for validation. Its frontmatter is:

```markdown
---
description: Commit with pre-commit validation
allowed-tools: Bash(git:*)
---
```